**Moving Telegram plugin state for multi-bot or per-project setups**

Running several Telegram bots, or keeping a separate setup per project, can mean storing state somewhere other than the default `~/.claude/channels/telegram`. The Telegram plugin in Anthropic's claude-plugins-official repository allows that override, so its setup skill does not assume the default. It has Claude print the real location and use the printed path for every later step:

```bash
echo "${TELEGRAM_STATE_DIR:-${CLAUDE_CONFIG_DIR:-$HOME/.claude}/channels/telegram}"
```

The order of precedence runs `TELEGRAM_STATE_DIR`, `CLAUDE_CONFIG_DIR`, `$HOME/.claude`. The skill that performs this lookup is `/telegram:configure`.